Hana has started hand-writing a web route that returns a small JSON file telling clients where to log in before using her museum-archive server. She is unsure which address it belongs at.

She can delete the route. That file is the Protected Resource Metadata (PRM) document, which Model Context Protocol (MCP) clients fetch to learn `authorization_servers` and `scopes_supported`. The MCP Python SDK builds it from `AuthSettings` and serves it itself.

```python
auth = AuthSettings.model_validate(
    {
        "issuer_url": "https://auth.example.com",
        "resource_server_url": "http://localhost:3000/mcp",
        "required_scopes": ["mcp:tools"],
        "validate_token_resource": True,
    }
)
```

Hana passes these settings to `MCPServer` as `auth`, together with a `token_verifier`. For a server at `http://localhost:3000/mcp`, the SDK serves the PRM document at `/.well-known/oauth-protected-resource/mcp`.